SEP-1024, created on 2025-07-22, limits its consent mechanisms to new installation flows for local Model Context Protocol (MCP) servers. The consent mechanisms are the dialog that shows the full command and the explicit approval that a one-click client must collect before running it. MCP servers that are already installed continue to work normally. Later protocol changes are not reflected in SEP-1024, so the current MCP specification is the place to confirm present requirements.